During a workshop at Anthropic's conference, a data analyst notices that one participant keeps shouting over the presenter, and later sees the same person trail another attendee through the hallway while filming her. The analyst wants to know whether this breaks a rule or is merely rude. Under the Code with Claude Code of Conduct, all three acts are listed as unacceptable: sustained disruption of sessions, workshops or other activities; deliberate intimidation, stalking or following; and harassing photography or recording of an attendee without consent. The list also covers offensive verbal or written comments about the personal characteristics the document names, such as age, race or disability. Lewd, sexually explicit or obscene language, gestures or imagery in public spaces appear on it, as do unwelcome physical contact or sexual attention, and clothing or behavior that is provocative, offensive or unsuitable for a professional environment.